**Runbook: switching a production application's prompts to Claude Opus 5.6**

This runbook covers an application that calls the Claude API directly and is changing its model to Claude Opus 5.6.

1. **Check which model the prompts were written for.** Prompts that run on Claude Opus 5.5 carry over as they are. Prompts written for an earlier model need one step first: work through Anthropic's prompting guidance for Claude Opus 5.5.

2. **Edit only for behavior you have seen.** Run your tasks on Claude Opus 5.6 with the existing prompts. A prompt change is warranted only where a specific behavior shows up, such as a coding agent that calls tools before stating its plan.

3. **Hand the edits to Claude Code if you prefer.** Its `/claude-api` command can update the prompts, and the last sentence of this example restricts it to behavior you confirm:

```text
/claude-api update my prompts for claude-opus-5-6 using https://platform.claude.com/docs/en/build-with-claude/prompt-engineering/prompting-claude-opus-5-6. Only fix behavior that I confirm.
```

4. **Measure effort again.** Effort is the setting that governs how much the model thinks. The level you chose for Claude Opus 5.5 produces a different amount of thinking on Claude Opus 5.6, so try several levels on your own tasks and include `low`. Record quality, tokens, and cost per task for each one.

5. **Deploy a revised system prompt to new conversations only.** Replacing the system prompt partway through a Claude Opus 5.6 conversation can fail the prefix check, and the request then returns a 400 error. Conversations already under way keep their original system prompt and receive the added instructions in a new message.